`bedrock` is the name of both a Cargo feature and a module in the Anthropic Rust SDK (beta), but the two differ in reach. The module `bedrock` is for Amazon Bedrock (`bedrock-runtime`) only. The feature `bedrock` turns on that module and also `bedrock_mantle`, the module for Amazon Bedrock (`bedrock-mantle`). Two other platforms have a simple one-to-one naming: Claude Platform on AWS uses `aws` for its feature and its module, and Microsoft Foundry uses `foundry` for both. All of these modules are imported from `anthropic::platforms`.